`command` and `user_prompt` are fields that rule conditions can check in hookify, the Anthropic plugin that builds hooks from markdown files. `command` belongs to bash events, which trigger on Bash tool commands, and it holds the bash command string. `user_prompt` belongs to prompt events, which trigger on prompt submission, and it holds the user's submitted prompt text. For stop events, which trigger when Claude wants to stop, the hookify README says to use general matching on session state.